**Exact clicks to publish a Linked billing app? Org is invoiced, not prepaid.**

There are two, and both buttons carry the same label. In the Claude Console, click **Publish app** for your app. A dialog box opens, and you click **Publish app** again there.

That is the whole flow for an organization with invoiced billing, meaning Anthropic invoices it for API usage. No **Prove your domain** step appears, and Anthropic doesn't review the app, so the second click makes it live for any eligible customer to link.

You need the Admin role in your organization, an app that's set up for Linked billing, and client authentication already configured. Claude Platform OAuth is a Beta Service, so its behavior can change during the beta.